**Which failed batch requests can be retried unchanged?**

*My pipeline resubmits every `errored` request from a Claude Message Batch as is. Is that a sound retry policy?*

Only for some of them. Branch on the error type first. In the Message Batches API, `invalid_request_error` signals a problem with the request body, which you have to fix before sending the request again. Other errors, server errors for example, can be retried directly. In the Python SDK the type sits at `result.result.error.error.type`, with `error` appearing twice:

```python
client = anthropic.Anthropic()

for result in client.messages.batches.results("msgbatch_01HkcTjaV5uDC8jWR4ZsDV8d"):
    outcome = result.result
    if outcome.type == "errored":
        if outcome.error.error.type == "invalid_request_error":
            print(f"Validation error {result.custom_id}")  # fix the body first
        else:
            print(f"Server error {result.custom_id}")  # retry directly
```

The `custom_id`, the identifier you gave each request, tells you which one to repair or resend.